A smart-greenhouse controller gives Claude a tool for adjusting vents and sprinklers, and streams the reply. The developer's worry is a command reaching the hardware with no zone or setting in it.

With the Anthropic PHP SDK (v0.5.0+ for named parameters), tool definitions go to `createStream` as `tools: $tools`. `MessageAccumulator` then assembles the final message and parses the streamed tool input, meaning the arguments that Claude supplies for the tool call.

```php
use Anthropic\Lib\Streaming\MessageAccumulator;

$stream = $client->messages->createStream(
    model: 'claude-opus-5-6',
    maxTokens: 64000,
    tools: $tools,
    messages: [['role' => 'user', 'content' => 'Open the vents in zone 3']],
);

$accumulator = MessageAccumulator::forMessages();
foreach ($stream as $event) {
    $accumulator->accumulate($event);
}
if (!$accumulator->isComplete()) {
    throw new RuntimeException('The stream ended early');
}
$message = $accumulator->message();
```

If the tool input isn't valid JSON, it comes back empty. The controller therefore validates the input, checking that the fields it needs are present, before running the tool.